# Cloud environments in Claude Code

A Claude Code cloud session always runs inside a cloud environment. Cloud sessions are available on the Pro, Max, Ultra, and Team plans, and Enterprise users have them when their seat includes Claude Code.

An environment controls four things about the sessions that run in it. It can allow or deny network access, set environment variables for the session, store network secrets, and run a setup script before Claude begins working.

Environments are not tied to the place where a session begins. The same ones apply from all six starting points:

- the Desktop app
- the Claude mobile app
- a browser at claude.ai/code
- a terminal, with `claude --cloud`
- cloud scheduled tasks
- Claude Tag

An environment that a developer prepares at claude.ai/code therefore also applies to cloud sessions started from the mobile app or the terminal. Each of the six surfaces can also route a session to a self-hosted environment.

Remote Control looks similar from the outside, because it too is used from the web and mobile interfaces, but it works differently. A Remote Control session links those interfaces to a session running on the user's own machine. That session reads the machine's files and uses the machine's network, and no cloud environment is involved. A cloud environment's network access setting, variables, and setup script consequently play no part in it.